The invoice says one thing and the spreadsheet says another: this mismatch is common when someone projects Claude API cost per task by reading code and pricing one request. Checking the projection against a known monthly bill is exactly how such an error gets caught. In most cases the projection treated the workload as a single turn and missed what accumulates as the conversation continues. That missing piece is multi-turn history growth. It is the likely cause, not a guaranteed one, so it is the first thing to examine.